Priya runs digital support for a furniture retailer. Her chatbot campaigns work on the website, and now the company is shipping phone apps. She wants one campaign strategy for both, not a separate plan for each screen.

The Zoom plugin, a partner-built Claude plugin in the GitHub repository anthropics/knowledge-work-plugins, has a use case for this goal, called "Virtual Agent Campaign Web and Mobile Wrapper". It is meant for teams that want one Zoom Virtual Agent campaign strategy across a website and native mobile wrappers. A wrapper here means an Android or iOS app that shows the campaign inside a WebView container.

The single strategy holds because the apps embed the same campaign URL that the website uses. Priya's team would configure and validate the campaign on the web, then carry it into the apps.